**Could someone show a complete "run the custom tool and report back" function for Claude Managed Agents in C#?**

The rule in the Managed Agents beta is that a tool you ran always gets a result event, whichever way it went. Output goes in a text block with `IsError` false, and null or empty output becomes "(no output)". An exception becomes a failure message with `IsError` true. The agent reads that message, so word it for the agent.

```csharp
Task Run(BetaManagedAgentsAgentCustomToolUseEvent call)
{
    string text;
    bool failed = false;
    try { text = RunCustomTool(call.Name, call.Input); }
    catch (Exception ex) { (text, failed) = ($"{call.Name} failed: {ex.Message}", true); }
    return client.Beta.Sessions.Events.Send(session.ID, new()
    {
        Events = [new BetaManagedAgentsUserCustomToolResultEventParams
        {
            CustomToolUseID = call.ID,
            Content = [new BetaManagedAgentsTextBlock { Text = string.IsNullOrEmpty(text) ? "(no output)" : text }],
            IsError = failed,
        }],
    });
}
```

`RunCustomTool` is your own code.